**Does `ant --debug` only work on some commands?**

*I've seen `--debug` used with the beta agent commands. I assumed it was specific to those and that I'd need a separate tool to troubleshoot a file upload.*

It isn't limited to the `beta:` namespace. In `ant`, the Claude API's command-line tool, `--debug` is a global flag that you can add to any command. Whenever you need to know exactly what the CLI sent to the Claude API and what came back, rerun the command with it:

```bash
ant --debug files upload --file ./report.pdf
ant --debug models list
ant --debug beta:agents list
```

Each run prints the HTTP request and response, with headers and body, to stderr.